**Q: What does the Canopy app actually have to do before it counts as working?**

The Canopy build plan, from Anthropic's archived anthropics/riv2025-long-horizon-coding-agent-demo repository, answers this in its functionality criteria. Create, read, update and delete (CRUD) operations must work for projects, issues, sprints, labels and components. Drag and drop has to work smoothly on both the board and the backlog, and sprints must be created, started and completed with proper state transitions.

Search should return relevant results in under 100ms. Filters must execute correctly in a JQL-like syntax, meaning queries such as `priority = High AND labels = "urgent"`. Data has to persist correctly in DynamoDB via the API, export/import must produce valid data that restores correctly, and keyboard shortcuts must work throughout the application. The last item is no data loss under normal operation.